**Q: What do `Connection closed`, `Tool execution failed` and `ANTHROPIC_API_KEY is not set` mean I should fix in the Kotlin MCP tutorial client?**

Each message from the Model Context Protocol (MCP) Kotlin tutorial client points to a different check.

- For `Connection closed`, check the server path that you passed to the client, and run the server command directly to see whether the server starts on its own.
- For `Tool execution failed`, verify that the environment variables required by that tool are set.
- For `ANTHROPIC_API_KEY is not set`, check your environment variables, because the client reads the Anthropic API key from the environment with `System.getenv("ANTHROPIC_API_KEY")` at startup and requires a non-blank value.